A developer at a travel-itinerary service copies the cluster configuration into the new server release's folder, runs `helm upgrade`, and watches it fail. The same files worked with the previous version.

One likely cause in a self-hosted Claude Managed Agents upgrade to 0.20.0 on Kubernetes is a missing release setting. The preparation has two parts. First, copy the server values file, `cma-server-values.yaml`, and each sandbox values file, such as `cma-values.yaml`, into the top directory of the extracted new archive. Second, add this line at the top level of every copy:

```yaml
release: 0.20.0
```

Without it, `helm upgrade` fails. The setting goes in all of the copies, so a travel service with one server values file and two sandbox values files edits three files. It sits at the top level, outside `server.config`.